`level_two_db`, the database from Level 2 (summary indexing), also appears in the Level 3 evaluation code of the Claude Cookbook's retrieval augmented generation (RAG) guide, published in July 2024. It is the database argument of the end-to-end evaluation, which scores final answers from `answer_query_advanced`. The retrieval evaluation in the same Python block receives a different object, `level_three_db`.

```python
e2e_accuracy, e2e_results = evaluate_end_to_end(answer_query_advanced, level_two_db, eval_data)
```